**Q: If we turn on security review in Claude Code, won't it hold up our pull requests until the agents sign off?**

Anthropic says it does not: verified findings are posted inline without blocking the team's review gates. Its cybersecurity page describes security review across the development loop in two stages. While writing code, Claude checks its own edits and fixes issues in the same session. Afterward, specialized agents re-examine pull requests against the codebase and post the findings they have verified. Anthropic offers this through two features, Security guidance in Claude Code and Code Review in Claude Code, with the goal of reviewing code for security at every stage of development.